`UserProfileId`, empty by default and checked against `^(uprof_[A-Za-z0-9_]{1,58})?$`, decides whose calls the roles of an Enterprise Frontier Safeguards (EFS) storage stack accept. Given a value, the roles accept only the calls that Anthropic makes for that one customer. With no value, they accept calls for the whole organization that `OrganizationId` names, which can include a company's other customers. A bucket for one customer of a company that offers Claude to its own customers must therefore never be deployed without this CloudFormation parameter.